**ShellCheck in Claude Code cloud sessions**

ShellCheck isn't among the tools pre-installed in Claude Code cloud sessions, so it has to be added. A setup script, the Bash script that a cloud environment runs as root before Claude Code launches, installs it in two lines: the shebang, then one command that updates `apt` and installs the package.

```bash
#!/bin/bash
apt update && apt install -y shellcheck
```